**Bringing a Files.com site into Claude**

A person who keeps files on a Files.com site and wants that site available inside Claude can use the MCP connector that Files.com offers for this purpose. The connector is listed in the Claude marketplace, where the entry is titled Files.com and the tagline beneath the name reads "The Secure File Orchestration Platform".